A script can approve its own tool call in a Claude Managed Agents (beta) session if it gets hold of a self-hosted worker's cloud credentials, a Claude API access token or an API key. The fix is to deny scripts access to those secrets, or else to have the client store its user's answer locally before sending it and execute calls in the `ask` state only when the stored answer is an allow. The exposure exists because the TypeScript reference custom tool loop accepts the earliest processed `user.tool_confirmation` as the decision without checking the sender.